Yuki inherited a Terraform project at a game studio. She edits the collector token used for trace export, runs a plan, and finds that Terraform reports nothing to change and never prints the token.

That behavior comes from write-only arguments. On the `anthropic_telemetry_destination` resource in the Anthropic Terraform provider, a write-only argument is never stored in Terraform state or shown in plan output. Setting one needs Terraform 1.11 or later.

Because the value is never stored, Terraform cannot see when it changes. Each write-only argument has a `_wo_version` companion, and sending a new value means changing that companion too. For request headers, the pair is `headers_wo` and `headers_wo_version`. Yuki raises the version from 1 to 2 alongside her new token, shown here as a placeholder:

```terraform
headers_wo         = { authorization = "NEW_TOKEN" }
headers_wo_version = 2
```